**I thought archiving a service account still let us edit its workspace role afterward. Can I downgrade an archived one to `workspace_user` as cleanup?**

No, an archived service account cannot be updated. If you call the Claude API's Update Service Account Workspace Member endpoint, `POST /v1/organizations/workspaces/{workspace_id}/service_accounts/{service_account_id}`, with the ID of an archived service account, the request is rejected. This holds whichever `workspace_role` you send, so lowering the role to `workspace_user` fails just as raising it would. A related rule covers the other half of the path: when the workspace is the archived one, the endpoint responds with HTTP 400.